A freelance web developer has picked up a client whose business runs on Wix. She saw a Claude marketplace plugin titled "Wix: AI website builder & custom domains" and assumed it was only for shop owners who want a site made for them. She writes code, and wonders whether it has anything for her.

It does. The same Wix plugin has a developer side, which the listing introduces with the words "For developers: build and deploy Wix apps". Its stated purpose there is to build, manage and deploy Wix sites and apps with AI-assisted development. That scope covers sites as well as apps, and it runs from building through management to deployment. She would use it by asking Claude to build features for her client's Wix CLI app, CLI meaning command-line interface.